If a team adds batches to its Claude Platform application, or adopts threads, compaction or Managed Agents, declined requests remain something its code can meet. The team should learn how a decline appears in whichever of these four it uses. Such a decline is called a refusal, and Anthropic's "Refusal responses" reference sets out how one shows in each of them.